**Agent skills support in the Anthropic Python SDK**

Agent skills gained API support in the Anthropic Python SDK with version 0.71.0, released on 2025-10-16. It was the only feature in that release. The Skills API reached general availability in the SDK much later, in version 0.124.0 on 2026-08-19, together with the Files API. Python installations at version 0.70.0 or below came before agent skills support was added.